**Q: We've decided we need user profiles for our platform on the Claude API. What's the basic setup?**

Two steps form the base:

1. Create a user profile for each end customer, meaning each customer who uses Claude through your product or platform. Send that profile's ID on every request you make for them.
2. Check that your end customers' requests carry a user profile ID.

Creating the profiles is only part of the first step, since the ID also has to go on each request. A third step applies if you offer end customers zero data retention (ZDR) in promptable offerings on certain models: you accept terms covering their traffic, check which end customers are eligible, and split your traffic into workspaces.